A data engineer at a logistics company loads claude.ai chat records into a warehouse table. His script re-sorts every batch by hand, because he assumed the newest chats arrive first and he worried that two chats with the same timestamp might swap places between runs.

The List chats endpoint among the Claude API's compliance endpoints, `GET /v1/compliance/apps/chats`, already defines its order. Results come back chronologically, time ascending, so the earliest chat is first. The timestamp used is the one named by the `order_by` parameter, which is `created_at` by default. When two chats tie on that timestamp, their id decides the order.

```http
GET /v1/compliance/apps/chats?order_by=created_at
```

With this request he receives the oldest-created chats at the top, and he can append rows in the order the endpoint delivers them.